`joinMeetingWithRetry` is the method in the Zoom plugin's Linux Meeting SDK bot example that attempts to join a meeting up to `join_retry_attempts` times. After a retriable error, or when the owner of the OBF ("on behalf of") token is not present, it sleeps for a constant `join_retry_interval_ms` and tries again. It returns false on a non-retriable error or once the attempts are used up.

```cpp
bool joinMeetingWithRetry(
    uint64_t meetingNumber,
    const string& password,
    const string& obfToken,
    const string& botDisplayName
)
```